Zero records came back, and the contractor wiring up security alerts for a craft brewery's Claude organization has spent an hour widening the date range further and further into the past. Nothing changes.

An empty `data` array is a valid response from the Compliance API Activity Feed when filtering on `activity_types[]=org_security_control_attestation_updated`. For Security posture activities, the feed contains only changes made since it began recording them for that organization, so an earlier `created_at.gte` cannot reach anything older. It remains empty until someone makes or changes an attestation, which is a person's recorded statement about a security control.

Three steps sort it out. First, confirm that the organization has these activities. Second, have someone attest to a control. Third, wait a while and send the same request again, since these activities can take longer to become queryable than the feed's usual 1-minute indexing lag.